**Strange ordering: a result event showed up for a tool call ID my C# client hasn't seen yet. Is my Claude Managed Agents stream broken?**

The stream is fine. The server's result for a custom tool call, a `BetaManagedAgentsUserCustomToolResultEvent`, can arrive ahead of the call it answers. A client of the beta API (`client.Beta`) should record every `CustomToolUseID` that has a result, remove it from the calls it approved and is waiting to run, and refuse to run that call later:

```csharp
Dictionary<string, BetaManagedAgentsAgentCustomToolUseEvent> approved = [];
HashSet<string> closed = [];

// In the switch on e.Value:
case BetaManagedAgentsUserCustomToolResultEvent result:
    approved.Remove(result.CustomToolUseID);
    closed.Add(result.CustomToolUseID);
    break;
```

Guard the handler for incoming calls with `case BetaManagedAgentsAgentCustomToolUseEvent call when !closed.Contains(call.ID):` so that an answered call is skipped.